**Our stack on Claude Opus 4.7 leans on the advisor tool. Would moving to Claude Opus 4.8 have meant giving up tools?**

It would not have. Claude Opus 4.8 launched on May 28, 2026 with the same set of tools and platform features as Claude Opus 4.7. The advisor tool was one of three features specifically announced that day as supporting the new model; the other two were task budgets and computer use. So an application built around the advisor tool, task budgets, or computer use had support on Claude Opus 4.8 from its launch date.